**Q: So I've got a call list in Zoom Auto Dialer and now I want to work with the prospects inside it. What can I do on the list's prospects URL?**

The path `/dialer/call-lists/{callListId}/prospects` in the Zoom Auto Dialer API supports three methods:

```
GET   /dialer/call-lists/{callListId}/prospects
POST  /dialer/call-lists/{callListId}/prospects
PATCH /dialer/call-lists/{callListId}/prospects
```

GET lists all prospects in the call list, with the operation ID `ListAllProspectsInCallList`. POST creates one prospect, with the operation ID `CreateProspect`. PATCH updates prospects in batch, with the operation ID `UpdateProspects`.

Notice that POST here handles a single prospect while PATCH handles a batch. The three operations are part of the Prospect Management tag in the Auto Dialer reference of the Zoom plugin, a partner-built Claude plugin in the anthropics/knowledge-work-plugins repository.